Three labels appear in a pull request for a pet-grooming booking app: `utils`, `data` and `claude-tools`. Each marks a folder of instructions that Claude should load for a certain job, and the reviewer cannot tell which one handles rescheduling.

All three are names to avoid for Agent Skills, the Claude Platform feature in which a `SKILL.md` file teaches Claude a task. The problems fall into three groups:

- Vague names: `helper`, `utils`, `tools`
- Overly generic names: `documents`, `data`, `files`
- Names with reserved words: `anthropic-helper`, `claude-tools`

The last group breaks a firm rule, since the `name` field cannot contain `anthropic` or `claude`. The first two groups say nothing about the activity. Names such as `rescheduling-appointments`, `reporting-bookings` and `writing-reminders` tell the reviewer what each Skill does, using only lowercase letters and hyphens.